Before an upcoming conversation, a user may ask for prep or a briefing on a meeting, person or account. The Claude marketplace listing for Meeting Memory by Grain assigns requests of this kind to one component, which readies the user by drawing on Grain meeting history. That component is called prep-me.